**Memo to finance: four assumptions to fix in the Claude API cost forecast**

The draft forecast for our meeting-notes assistant makes four assumptions that do not match how the Claude API counts and bills tokens.

**1. "Prompt length never changes the rate."** Long-context requests are billed at standard pricing, with one exception. On Claude Haiku 5.5, prompts over 100,000 tokens cost more. If we run full transcripts through Claude Haiku 5.5, the forecast needs a separate line for prompts above that threshold.

**2. "Thinking is paid for once."** Thinking is the reasoning Claude generates before its answer. It is billed at output-token rates a single time, at generation. However, on models that keep previous thinking blocks, Claude Haiku 5.5 among them, those blocks join the conversation history and are billed as input tokens on later requests. A ten-turn chat pays for its first turn's thinking as output once and then as input on the turns that follow.

**3. "Each request thinks the same amount."** Under adaptive thinking, Claude sets its thinking allocation dynamically, so the token count differs between requests. Wherever we use that mode, the forecast should carry a range drawn from many requests.

**4. "Cached text doesn't take up room."** With prompt caching, a response's `usage` field splits input across `input_tokens`, `cache_read_input_tokens` and `cache_creation_input_tokens`. All three count toward the context window, the model's token limit for input and output together. Caching will not let a conversation run longer before reaching that limit. The price of a cache read also differs by model, so no single figure should be copied across models.